**Three servers you didn't add in the MCP Inspector**

Opening the MCP Inspector web client for the first time shows three servers already listed. One is the example server hosted by the MCP org, reached over Streamable HTTP and authorized with OAuth through dynamic client registration. Another is the canonical reference server known as "everything", and the third is a filesystem server limited to `/tmp`. They come from the web client's first-launch seeding of the catalog, its server list file. The CLI and TUI behave differently, and the catalog they seed is empty.